**Q: If I mention TEKS when asking for a science lesson, that's enough for the lesson-planning skill to pick up my state, right?**

Yes. In Anthropic's `k12-lesson-plan-creation` skill (repository anthropics/k12-teacher-skills), the science reference tells Claude to scan the conversation for any state signal. Three kinds count: a state name, a state-specific code such as TEKS, SOL, OAS or CA-NGSS, or a statement like "I teach in [state]." When Claude finds one, it is told to store the state and pass it as the jurisdiction in the standard lookup against the Learning Commons Knowledge Graph, the connector that gives Claude access to academic standards across all 50 states. The default standard framework is also updated to match that state.